**We access Claude through Amazon Bedrock. I assumed dynamic workflows only work with a direct Anthropic account. True?**

Not true. Dynamic workflows, the Claude Code feature in which Claude writes a script to orchestrate many subagents, are available on Amazon Bedrock. They are also offered on Google Cloud's Agent Platform and on Microsoft Foundry. On the Anthropic side, they are available on all paid plans and with Anthropic API access. Keep the version requirement in mind as well: dynamic workflows need Claude Code CLI v2.1.154 or later, which the Python package `claude-agent-sdk` bundles from version 0.2.90 up.